**How Go programs cache a long system prompt on the Claude API**

Prompt caching on the Claude API is controlled by a cache marker that the request attaches to a content block. In the Anthropic Go SDK that marker is the `CacheControl` field. The `System` field of a message request is a slice, `[]anthropic.TextBlockParam`, so each system block can carry its own settings. When the last system block holds the marker, the tools and the system prompt are cached together.

```go
System: []anthropic.TextBlockParam{{
    Text:         longSystemPrompt,
    CacheControl: anthropic.NewCacheControlEphemeralParam(), // default 5m TTL
}},
```

The constructor `anthropic.NewCacheControlEphemeralParam()` takes no arguments and yields the default time to live (TTL), which is 5 minutes. A program that wants the entry to last an hour writes the struct out instead of calling the constructor, and names the TTL:

```go
System: []anthropic.TextBlockParam{{
    Text:         longSystemPrompt,
    CacheControl: anthropic.CacheControlEphemeralParam{TTL: anthropic.CacheControlEphemeralTTLTTL1h},
}},
```

Note the doubled `TTL` in the constant name `CacheControlEphemeralTTLTTL1h`; that spelling is correct.

Choosing the block by hand is optional. `anthropic.MessageNewParams` has a `CacheControl` field of its own at the top level of the request. Setting it tells the platform to put the marker on the last cacheable block automatically. The two placements differ in who picks the position: a block-level marker sits where the developer wrote it, and the top-level field resolves to whichever cacheable block comes last in that request.